A Claude user who wants to find products from a network of attested merchants, and then verify those products, can use a marketplace plugin built for that purpose. The merchants it covers belong to droplinked's own network, described in the Claude marketplace as "KYB-attested". That plugin is named droplinked, and its page is at claude.com/marketplace/plugins/droplinked.